**Runbook: pause points for automation that operates Anthropic resources**

Use this runbook for unattended jobs. Each pause point names an operation, the risk, and the step to take first.

**Pause 1: deleting a project with the Compliance API**

Since December 11, 2026, the Compliance API has been able to delete projects in the new projects experience and their files.

- Risk: deleting such a project also deletes its remote sessions. Chats that continue in those sessions can be affected.
- First step: export whatever you must keep, and send the delete request only after the export has finished.

**Pause 2: applying a plan after upgrading the Anthropic Terraform provider**

The provider release announced on December 15, 2026 had breaking changes: some arguments and attributes became objects.

- Visible risk: a configuration that sets one of them as a string stops at `terraform plan`.
- Hidden risk: a configuration that compares one of them with a string gets no error. Terraform can then change, destroy, or create resources.
- First step: consult the provider's changelog for the full list and the steps, find string comparisons on the listed names, and read the plan in full. A plan that completes does not prove that the configuration is right.

**Pause 3: calling the Claude API from inside a Managed Agents sandbox**

On December 15, 2026, the Claude API started to reject more calls from Claude Managed Agents cloud sandboxes with `limited` network access.

- Risk: calls such as those that use another organization's API key or token can fail. Because the errors reached sandboxes in stages, a successful test is weak evidence.
- First step: identify which organization owns each key or token used in a `limited` sandbox.